Setting `workspace_id` in the Anthropic Terraform provider (beta) is optional on the Claude API, and it normally does not select where resources go. The credential determines the workspace. If `workspace_id` names a different one, the provider stops. One exception has applied since provider version 0.2.0: an API key that isn't scoped to a workspace acts in whichever workspace `workspace_id` names. Admin API keys are excluded from that exception.